# One Name, Two Toolsets: What `configs` Means

A toolset is a group of related tools that a request or agent enables together. Two Claude toolsets have a `configs` setting, and both appeared in changes dated August 19, 2026.

**Computer use on the Claude API.** The computer use tool left beta that day as `computer_toolset_20260801`. Its `configs` provides per-member configuration, meaning settings for individual members of the toolset. The toolset needed no beta header, supported batch actions (several actions in one turn), and had `zoom` enabled by default. Earlier beta versions such as `computer_20251124` stayed available, and upgrading from one changes the request shape and tool handling.

**Claude Managed Agents.** In `agent_toolset_20260401`, `configs` is an array of entries, one for each tool being configured. An entry is identified by its `name` and typed by an optional `type`. The update let the web tools be limited to chosen sites: the `web_search` and `web_fetch` entries accepted `allowed_domains` or `blocked_domains`.

```json
"configs": [
  { "name": "web_search", "blocked_domains": ["forum.example.com"] },
  { "name": "web_fetch", "allowed_domains": ["docs.example.com"], "max_content_tokens": 8000 }
]
```

Two options belong to one tool each. The `web_fetch` entry accepted `max_content_tokens`, and the `web_search` entry accepted `user_location`. Existing requests that passed only `name`, `enabled`, and `permission_policy` continued to work. In the typed SDKs, the entries became per-tool types.

After changing an agent's tool entries, a developer can review a run in the Claude Console session viewer. Its redesign on the same date added an Inspector panel that shows per-tool statistics and raw events, along with session details and cost.